`stop_reason: "schema_enforcement_failed"` means that output never matched its schema; on a stream, the same failure can appear as an `error` event. On a message thread, the beta Messages API feature (header `message-threads-2026-08-12`) that keeps a conversation on the server, the API might not store such a response, although the SDK's thread helper can keep it. If you write your own thread loop and use a schema or strict tools, exclude that response from your history and start a new thread without it. Don't wait for a 404 to prompt the restart.